**Q: Should my tunnel token be pasted into the cloudflared command line when running a Claude MCP tunnel with Docker Compose?**

The quickstart for MCP tunnels on Claude Platform (research preview) doesn't do that. The `cloudflared` service, one of the two containers in the tunnel stack, receives `TUNNEL_TOKEN` from the environment, so you export the token copied from the Claude Console first. The command is just `tunnel --no-autoupdate run --url http://localhost:8080`:

```yaml
  cloudflared:
    image: cloudflare/cloudflared@sha256:0e56c13c7058fcef9c4f0e7d83372f82330548dbf8f8b366f3d8b506526d93b2
    command: tunnel --no-autoupdate run --url http://localhost:8080
    environment:
      - TUNNEL_TOKEN
    network_mode: "service:mcp-proxy"
    restart: unless-stopped
```

Keep two other details when copying this: the `cloudflare/cloudflared` image is pinned by digest, and `network_mode` is set to `"service:mcp-proxy"`, naming the proxy service that listens on port 8080.